Incumbent-derived gold is a set of eval reference answers produced by the model currently in use, and it is most harmful in a migration to another Claude model. With such references the incumbent looks best by construction, while the successor loses points for every stylistic difference. Two remedies exist. Grade with a rubric or a pairwise judge in preference to reference similarity, or have a human verify a sample of the references before relying on them.